Tomás wrote a handler in his TypeScript Agent SDK build bot that explains why Claude Code refused to start. In testing, some launch failures reach the handler with a clear reason, while others only print to stderr and exit.

The handler reads `startup_failure_reason` (Agent SDK v0.3.274 or later), which arrives on a result message. By default that result comes only for some values of the `SDKStartupFailureReason` type. Setting `CLAUDE_CODE_STARTUP_FAILURE_RESULTS` to `1` in the `env` option makes it arrive for every value:

```typescript
import { query } from "@anthropic-ai/claude-agent-sdk";

for await (const message of query({
  prompt: "Hello",
  options: {
    env: { ...process.env, CLAUDE_CODE_STARTUP_FAILURE_RESULTS: "1" },
  },
})) {
  console.log(message);
}
```

If Tomás leaves the variable unset, his bot has to check stderr and the exit code to detect a startup failure.